**Q: After the user finishes the third-party OAuth flow, can my MCP server hand the access token back to the client so that the client holds it?**

No. The 2026-07-28 Model Context Protocol (MCP) specification states that an MCP server MUST NOT transmit credentials obtained through URL mode elicitation to the MCP client. URL mode elicitation directs the user to an external URL so that the interaction stays outside the client. Third-party credentials MUST NOT transit through the MCP client at all, and the client must never see them, which protects the security boundary.

These credentials are also distinct from the ones that the MCP client uses to access your MCP server. Keep the third-party tokens on the server, which is responsible for storing and managing them.